Host regexes can't allow Claude Code plugin marketplaces on disk, since `file` and `directory` sources have no host for a `hostPattern` entry to match. A regex over their `path` does that job. Without a leading `^` it can match at any position in the path, and with one it fixes the prefix, as `^/opt/approved/` does. The entry type is `pathPattern`, used in the managed `strictKnownMarketplaces` key:

```json
{
  "strictKnownMarketplaces": [
    { "source": "pathPattern", "pathPattern": "^/opt/approved/" }
  ]
}
```